A sailing-weather app's team would like its agent server's log to appear in the same OpenTelemetry collector as everything else. Someone set a log-export variable for that purpose on 0.18.0, saw nothing arrive, and forgot about it.

The variable is `OTEL_LOGS_EXPORTER`, and self-hosted Claude Managed Agents 0.18.0 ignores it. Release 0.20.0 acts on it. With `otlp`, the server log goes to the OpenTelemetry collector, which is what this team wants. Lines in that log can identify people, so the team should take that into account before choosing `otlp`.

The forgotten value needs a look before the upgrade. Release 0.20.0 accepts `otlp`, `console`, or `none`, and the server doesn't start with any other value. A deployment that doesn't want to export the server log should unset the variable.